A QA lead once watched a rewrite pass every test and then produce wrong totals on an unusual order. Now a new rewrite is finished, and she does not want to accept an AI's word that it matches.

The README of the Code Modernization plugin for Claude Code describes her experience. It argues that modernization fails quietly: the new code passes the tests someone wrote and differs on the inputs nobody thought of. For that reason the plugin builds its proof from evidence a script can check, not from the model's opinion.

The command is `modernize-verify <name>`, with `<name>` as the system's label. She runs it after a build, ideally in a fresh session. It redoes the work instead of trusting the notes the build left behind, and it gives one verdict per module.